A hobbyist reading through a cloned project notices that the serial library is bundled, while the tool that writes firmware to the chip has to be installed separately. He considers copying it into the folder to save everyone a step.

The m5-onboard skill of the cwc-makers plugin, in Anthropic's claude-plugins-official repository, leaves `esptool` out on purpose. It is licensed GPLv2+, and keeping it in the user's pip-managed environment keeps the repository cleanly Apache-2.0. The skill instead declares it in `requirements.txt` for explicit setup and checks that it is importable with `importlib.util.find_spec("esptool")`. Subprocess calls use this form:

```python
[sys.executable, "-m", "esptool", ...]
```

Because the subprocess inherits user-site, the pip-installed module imports cleanly without living in the repository tree.